**Our team assumes that canceling a Claude Message Batch halts every request in it on the spot. Can we rely on that?**

No, that assumption is too strong. Once cancellation of a Message Batch is initiated in the Claude API, the batch first enters a state called `canceling`. While the batch is in that state, the system may complete any requests that are in progress and non-interruptible, and it finalizes the cancellation after that.

Calling `POST /v1/messages/batches/{message_batch_id}/cancel` therefore starts the cancellation, but some requests that were already underway may still run to completion before it is final.